Six tools whose names share the prefix `ids_` belong to a single plugin for U.S. fixed income data in the Claude marketplace:

- `ids_classify_trade_size`
- `ids_compute`
- `ids_describe_concept`
- `ids_get_reference_data`
- `ids_get_schema`
- `ids_query_trades`

The plugin that offers this set queries bond trades reported to FINRA TRACE and MSRB RTRS and looks up bond reference data. It is called ICE Data Services.